**I just started resizing screenshots and deferring tools in my Claude agent. How do I know I haven't wrecked prompt caching?**

Run cache diagnostics after each change to confirm that your cached prefix survives. Token-trimming levers on Claude Platform interact with the prompt cache and with one another, so the number that matters is the net effect on cost. The two you picked have a good record: on an earlier Claude model with caching on, Anthropic's issue-triage agent got cheaper with image resizing and tool search, both on a run of 20 real bug reports with screenshots and on a longer variant with 2.6 times the tokens. Check your own cache anyway whenever you adjust a lever.